**Team-to-Enterprise migration and members' skills**

A Team-to-Enterprise migration moves a whole organization from the Claude Team plan to Claude Enterprise, and it retains members' skills. The skills reappear once an admin re-enables them. This differs from a personal-account migration, in which an individual's Claude account moves into the organization through a domain claim. In that case custom skills do not transfer, and the member has to export them beforehand to keep them.